The following Python SDK request for a Claude Managed Agents (beta) environment looks complete, since both Python registry hosts are listed, but the API rejects it with a 400 error:

```python
environment = client.beta.environments.create(
    name="data-analysis",
    config={
        "type": "cloud",
        "packages": {"pip": ["pandas"]},
        "networking": {
            "type": "limited",
            "allowed_hosts": ["pypi.org", "files.pythonhosted.org"],
        },
    },
)
```

Under `limited` networking, naming registries by hand is no substitute for the flag that any environment with `packages` needs. The request passes this check once `"allow_package_managers": True` is added inside `networking`; the field defaults to `false` when left out.